Kofi has to port a game studio's build system to a new toolchain, a job far too large to finish in one afternoon. He assumes that his plan already puts him on the strongest model in Claude Code.

That assumption is wrong. Claude Fable models are the most capable models in Claude Code and are suited to tasks larger than a single sitting, but no Fable model is the account-type default on any plan or provider. Kofi has to select one explicitly. For Fable 5.2, which requires Claude Code v2.1.321 or later, he runs `/model fable` or launches with:

```bash
claude --model fable
```

In Claude apps gateway sessions he would run `/model claude-fable-5-2` instead. To keep Fable working toward the finished port, he sets a goal. Depending on his plan and seat tier, Fable usage can bill to usage credits.